**Code review: teardown script for an old beta MCP tunnel on Helm**

Context: a Claude Enterprise team replaced a tunnel marked "This is a beta tunnel". The new install is named `mcp-tunnel-3`, and the old one uses the default name, `mcp-tunnel`. The submitted script was:

```bash
helm uninstall mcp-tunnel-3 -n mcp-tunnel-3
```

**Blocking: wrong target.** `mcp-tunnel-3` is the name given to the replacement when it was set up beside the old install. Any removal command that names it acts on the new install. Use the old install's name.

**Blocking: no scale-down or wait.** The uninstall should run only after the pods are deleted:

```bash
kubectl -n mcp-tunnel scale deployment/mcp-tunnel --replicas=0
kubectl -n mcp-tunnel wait --for=delete pod --timeout=330s \
  -l app.kubernetes.io/instance=mcp-tunnel,app.kubernetes.io/component=gateway &&
  helm uninstall mcp-tunnel -n mcp-tunnel
```

Should the wait time out, look for a stuck pod with `kubectl -n mcp-tunnel get pods` before repeating the commands. Run the sequence for each install of the old tunnel.

**Question: how was each install deployed?** For Argo CD or `kubectl apply`, drop `helm uninstall` and the `&&` before it. Argo CD needs automated sync switched off first, and the install's Application is deleted when the pods are gone. For `kubectl apply`, delete the resources in that install's manifests from the cluster at the same point.

**Follow-up: credentials.** After the old tunnel is archived, delete the old install's Secret, by default `mcp-tunnel` in the `mcp-tunnel` namespace. That command must not name `mcp-tunnel-3` either.